An agent translating code with the Claude Code Migration Kit does not decide for itself how to handle the migration's gap, whether that gap is lifetimes, ownership, nullability or something else the user specifies. The answer for each site comes from a lookup, since `migration/inventory.tsv` devotes a single row to every site. The kit's rulebook template, `templates/RULEBOOK.md`, sets out this arrangement in section 5 under the heading "The gap inventory."